**`400` from Remove Slack Channel**

`400` in reply to a Remove Slack Channel request points to the channel removal rules. They are part of the Claude Tag channel and workspace rules, which cover setup, removal, and Enterprise Grid rules. Any other kind of failure is a matter for Claude Tag API troubleshooting. Remove Slack Channel is an endpoint of the Claude Tag API, which is in beta and available to Claude Enterprise organizations only.